**The one deployment link you copy by hand**

Most connections between Claude Managed Agents files resolve themselves: write a relative path, and the Anthropic CLI's `ant apply` (2.18.0 or later) fills in the ID. Attaching a vault to a deployment works differently, because a path such as `../vaults/team.yaml` is not accepted for it. The vault has to exist before the deployment can name it. Sync the vault, find the `vlt_...` ID that `claude-lock.json` recorded, then paste it into the deployment's `vault_ids` field and apply the deployment.